**Should plugin settings be committed to git?**

Under the pattern that Anthropic's plugin-dev toolkit recommends for Claude Code plugins, the per-project settings file does not belong in git. It should be listed in `.gitignore`, and managing it is left to the user. The rule appears among the key characteristics given by the toolkit's `plugin-settings` skill, and the file that it applies to is `.claude/plugin-name.local.md`.